A Claude Code search that is slow, or that turns up fewer matches than you expected, may be explained by WSL if that's where you run Claude Code. Reading from disk incurs performance penalties when work crosses file systems on WSL. Three remedies address this: narrower searches, moving the project to the Linux filesystem, or running Claude Code natively on Windows.